**Worked example: mapping one project onto Atlassian Forge Skills**

Suppose a developer plans an Atlassian Forge project whose goal is a connector for Rovo Chat. The developer wants to know which stages fall within Atlassian Forge Skills, a plugin from the Claude marketplace for Forge app builders. Each stage below is checked against the plugin's listing.

1. **Starting the app.** The project needs an initial structure, a step known as scaffolding. The plugin covers it, and its listing mentions templates, dev spaces and this command:

```
forge create
```

2. **Building the connector.** Teamwork Graph connectors are the kind of connector that the plugin helps build. The listing names Rovo Search and Rovo Chat as their targets, so a Rovo Chat connector is in scope, and a Rovo Search connector would be as well.

3. **Tracking down a fault.** If the app misbehaves during development, the relevant capability is systematic debugging.

4. **Reviewing before release.** Once the app appears ready, pre-deploy review applies. As the name indicates, this review comes before the app is deployed.

5. **Deploying.** Deployment is covered too. The listing groups it with scaffolding in the phrase "scaffold and deploy apps".

All five stages of this hypothetical project correspond to something that the listing names. The order shown here belongs to the example, since the listing gives the capabilities without numbering them as steps.